**We set up one application inference profile per tenant on Bedrock. Now a tenant is moving to EFS, so I just add their project ID on top, right?**

That combination isn't allowed. Once an Amazon Bedrock request names an end customer's project for Enterprise Frontier Safeguards (EFS), it can't use an application inference profile. Since every EFS request has to name the project, that tenant's EFS traffic to Claude needs to stop going through the application inference profile.

If your service calls Bedrock from an AWS SDK, supply the project ID through the `projectIdentifier` parameter. The request also needs the `user_profile_id` of the profile linked to that project. Don't work around the restriction by leaving the project out, because such a request can be served without EFS and with no error.